**Q: I'm new to Claude Code and just added the Intercom plugin. How am I supposed to phrase things so that it looks at our support data? Is there a query syntax to learn?**

Plain natural language is how you use it. Ask about your Intercom data the way you would ask a colleague, and the plugin's Intercom Analysis skill, which retrieves conversations and identifies recurring themes, triggers automatically. The plugin's listing in the Claude marketplace suggests two example prompts:

```
What are the top support themes this week?
```

```
Search Intercom for conversations about billing errors.
```

The first example asks for recurring themes over a period, and the second asks for conversations on one topic.